Claude Platform on AWS does not replace Amazon Bedrock; both remain available side by side. It is the right pick for a project that needs AWS-native IAM access control and AWS billing together with full parity with Anthropic's API, which it matches apart from some per-feature exceptions. Bedrock, which AWS operates as a partner, is the right pick when the project needs Bedrock's own ecosystem.